A private equity analyst is sure that a company on her list has raised money, yet the quick totals for it come back as all zeros. The S&P Global funding-digest skill, which lives in the anthropics/financial-services repository and builds a one-slide funding briefing from Capital IQ data, has a rule for this. It works with two funding tools: `get_funding_summary_from_identifiers`, the summary tool, and `get_rounds_of_funding_from_identifiers`, the rounds tool. The skill describes the summary tool as less reliable. If the summary tool errors or returns zeros, Claude falls back to `get_rounds_of_funding_from_identifiers`. The rule also applies when nothing has visibly failed: "Never rely on the summary tool as the sole data source."